The Ambiguous plugin for Claude, which belongs to a workspace of 17 productivity apps for human-AI collaboration, names its tools on its Claude marketplace page. Several of them concern spreadsheets, slides and tasks. Three names contain "sheet," one refers to conditional formatting, one to a slide, and two to tasks.

```
add_sheet_column
add_sheet_rows
add_sheet_tab
add_conditional_format
add_slide
add_task_attachment
add_task_comment_reaction
```